The Changelog is the ninth and final section of the Model Context Protocol (MCP) group charter template defined in SEP-2149, the MCP Group Governance and Charter Template created 2025-01-15 and marked Final. It tracks the versions of the charter, giving the date and the changes for each. It carries no "(WG only)" label, so it belongs in the charters of Working Groups and Interest Groups alike.